**Claude Code: `ui.render (<site>) refused:`**

This line, like `ui.render (<site>): the chain settled on a tree that does not validate` in the debug log, means that the tree at a render site exceeds a size limit. Either line names the site and then the reason. Change the mods that draw there so their `ui.render` hooks return smaller trees, or ask their authors to. A transcript line starting with `hooks` means several loaded mods have a `ui.render` hook for that site, so check each mod's tree. Before v2.1.307, `refused:` reported any tree that didn't validate.